**Claude Opus 5.6 and Claude Sonnet 5.6: no pre-clearing warning**

Claude Opus 5.6 and Claude Sonnet 5.6 differ from the usual behavior when the memory tool is combined with context editing, the beta Claude API feature that clears content such as old tool results. Normally the API warns Claude, as the context nears the clearing threshold, to save important information first. On these two models the API sends no such warning. Developers using either one should test whether Claude writes what it needs to its memory files in time.